**Is there a Zillow integration for Claude?**

Yes. Zillow is listed as a plugin in the Claude marketplace on claude.com, at claude.com/marketplace/plugins/zillow, and the page has an "Add to Claude" button. The listing sums up the plugin in one line: "Search homes, rentals, neighborhoods, and affordability." Those four words map to what the listing goes on to describe, which is searching U.S. homes for sale and for rent, looking at real estate insights for a city or neighborhood, and calculating how much home someone can afford along with monthly mortgage payments.